**Song lyrics, ingredient lists and other text that has no tidy sentences**

Lines of a poem or bullet points on a product sheet are not organized as sentences. Sent as plain text or as a PDF, they would still be chunked by sentence, since the Claude API applies that rule to both types when preparing citations. A developer who wants citations to follow lines, items or speaker turns, or to be finer than a sentence, needs a format that receives no additional chunking. For Claude API citations, that format is the custom content document.